Rerunning the `export` of `ANTHROPIC_AUTH_TOKEN` is the first fix when Claude Platform Admin API requests begin to return 401. The admin access token in that variable is short-lived, and nothing renews it in place. This command gets a new token if the old one has expired:

```bash
export ANTHROPIC_AUTH_TOKEN=$(ant auth print-credentials \
  --profile admin --access-token)
```

Should 401 responses continue, sign in again with the same `ant auth login` command you used originally, then run the `export` once more.